**Q: Cost and reliability features for production traffic with Claude on Google Cloud?**

A: Anthropic names two: dedicated capacity and prompt caching. On its Claude on Google Cloud page, under the heading "Optimize performance and efficiency," Anthropic says these two features let teams control costs and maximize reliability, with the aim that production workloads "run fast and stay predictable." Claude on Google Cloud is the offering for running Anthropic's Claude models on Google Cloud's infrastructure, and Anthropic presents dedicated capacity and prompt caching together as its tools for cost control and reliability in production.